Teams that already treat configuration as code can bring Claude's Slack setup into the same practice, either by storing it in version control or by managing it with Terraform. Related needs include limiting Claude to a list of approved channels, assigning a channel's tools from a script, and auditing the settings in place. All five lead to the Claude Tag API. It controls Claude Tag, where Claude answers mentions in Slack threads, and it is a beta for Claude Enterprise organizations only.